**Practice documents in the ip-legal cold-start interview**

The cold-start-interview skill in the ip-legal plugin of Anthropic's claude-for-legal repository warns Claude not to skip the user's practice documents. These include the portfolio list, brand guidelines, cease-and-desist templates, enforcement playbook and open source policy. The skill gives its reason directly: "The interview tells you what they think their posture is. The documents tell you what it actually is. Both matter."